**Claude Code integrations and MCP servers**

Claude Code can integrate with CI/CD, version control and observability platforms (the systems that teams use to monitor running software). For CI/CD it integrates with GitHub Actions, and for version control it supports git operations. It can also connect to various platforms via MCP servers, which are servers that follow the Model Context Protocol, an open standard.